PocketSmith Complete Access, which connects Claude to a user's live data in the PocketSmith personal finance software, has a set of budgeting features that its listing groups under "Keep your budget in check". Through it, a user can review budget performance, analyze spending trends across periods and find recurring expenses. Monthly reviews and financial health snapshots are accessible as well.